The follow-up request in keep-tail compaction (Claude API, beta header `compact-2026-09-04`) is the first one sent after older turns have been summarized. Its messages come in three parts:

1. The compaction block that the API returned.
2. The kept recent turns, copied exactly as they stand in the history, with their thinking blocks included.
3. The new `user` message.

The kept turns are not edited, and thinking blocks are not removed from them.